A landscaping franchise's scheduled job occasionally gets a "service unavailable" reply while reading Claude Enterprise security results, and its developer has started filing a support ticket each time.

For the Compliance API Security posture endpoint (`GET /v1/compliance/organizations/{organization_id}/security_posture`), the right response to a 503 depends on `error.details.error_code`. An `overloaded_error` with the code `posture_evaluation_failed` means that the result could not be produced: wait for `retry-after` and retry. If it recurs for one organization on later runs, contact Anthropic support once. A 503 without an `error_code`, like a 504 `timeout_error`, is a temporary failure that calls for exponential backoff.

```python
def retry_plan(status: int, body: dict) -> str:
    details = body.get("error", {}).get("details") or {}
    code = details.get("error_code")
    if status == 503 and code == "posture_evaluation_failed":
        return "wait for retry-after, then retry"
    if status == 504 or (status == 503 and code is None):
        return "retry with exponential backoff"
    return "handle elsewhere"
```